To avoid a `400` error when switching on an experimental Claude API feature, paste its name exactly as the feature's documentation prints it, from the first word through the last digit. The trailing date belongs to the name, so a version with the date cut off is no longer the documented string. In a raw HTTP request for the context editing beta, the full value looks like this:

```http
anthropic-beta: context-management-2025-06-27
```

SDK users put that same uncut value in the `betas` list.